Three candidate names sit in a pull request at a coffee subscription business: `roast_logs`, `-roast-claude` and `roast-archive`, the last copied from a bucket the team already owns. The reviewer must decide which one goes into the Claude storage registration.

The registration is an External Storage, Anthropic's record of an Amazon S3 bucket for customer-owned storage in Enterprise Frontier Safeguards (EFS, in beta). Its `provider_config.bucket_name` must be globally unique and 3 to 63 characters long. Only lowercase letters, digits and hyphens are allowed, dots are excluded, and the first and last characters must be a letter or digit.

The underscore rules out the first name, and the leading hyphen rules out the second. The third has a valid shape, but this team will let the setup file create the bucket, and in that case an owned bucket's name must not be reused. They need a fresh name.